**Q: My script crashes on settings events for MCP tools because the before and after values are missing. Shouldn't they always be filled in?**

Not for that setting. In a `claude_user_settings_updated` activity, which the Compliance API feed (`GET /v1/compliance/activities`) records when a user updates certain personal settings, the `previous_value` and `current_value` of `mcp_tools_enabled` can be null or absent. They are always null when the activity's `organization_id` is null.

Your script should handle three cases for each of the two fields: a value is present, the field is null, or the field is missing entirely. Such an activity still shows that the user changed `mcp_tools_enabled`, even though it doesn't show what the setting changed from or to.